Two engineers at a logistics startup disagreed about a reading recommendation. Priya maintains the company's MCP integration, while Owen only wants Claude to draft shipping notices using what Claude can already do. Each assumed the material was written for the other.

"A complete guide to building skills for Claude," published by Anthropic on January 29, 2026, is meant for both of them. A skill teaches Claude a workflow once so it is applied consistently. Anthropic says the guidance is relevant whether someone is building standalone skills that work with Claude's built-in capabilities, which is Owen's case, or enhancing an MCP integration, which is Priya's. The guide also contains a dedicated section on MCP + Skills for readers who want it, and that section suits Priya's work.